**Q: My agent in Claude Managed Agents uses the same model as my direct Messages API calls, and neither sets effort. They must be running at the same level, right?**

Not necessarily. Effort is always on in Managed Agents, and a default level applies when you give no value. For some models that default differs from the one in the Messages API.

To remove the guesswork, set the level in both products. Managed Agents accepts `effort` in two places: on the agent's model object, or in a session's model override. The Messages API uses a different location, `output_config.effort` on the request. Effort is the control for how many tokens Claude spends, trading response thoroughness against token efficiency.